`onSmartSummaryStateStarted` signals, in the Zoom Meeting SDK for Windows, that Smart Summary, Zoom's AI-generated meeting summary feature, is now active. The callback passes an `IMeetingStopSmartSummaryHandler*`, and calling `StopSmartSummary()` on it stops the summary. The handler is `nullptr` if the current user can't stop it. The Zoom plugin in Anthropic's knowledge-work-plugins repository shows the override with a null check:

```cpp
void onSmartSummaryStateStarted(
    IMeetingStopSmartSummaryHandler* handler) override 
{
    // handler is nullptr if current user can't stop it
    if (handler) {
        // Can stop if needed
        // handler->StopSmartSummary();
    }
}
```